An inventory-forecasting app wants an admin screen that shows when each retailer's Claude credentials run out. The retailers are connected through Linked billing (Claude Platform OAuth, in beta), and the developer has been saving only the new access token after each renewal.

A `200` answer to a token refresh holds four values: `access_token`, a new `refresh_token`, `expires_in`, and `refresh_token_expires_in`. All four matter. The old refresh token has been replaced, so the new one must be stored, and the two durations give the dates for the screen. Anthropic's Python refresh sample notes the clock before the request goes out and turns both durations into Unix seconds:

```python
issued_at = int(time.time())  # before sending
response = httpx2.post(
    "https://auth.claude.com/v1/oauth/token",
    json=request,  # the refresh request body
    timeout=httpx2.Timeout(10, connect=2),
)
body = response.json()  # on a 200
expires_at = issued_at + body["expires_in"]
refresh_expires_at = issued_at + body["refresh_token_expires_in"]
```

Keep both tokens and both expiry times in a secret store that only the refreshing service can read.